Redirect responses (301, 302, 307, or 308) from an MCP server behind a Claude Enterprise MCP tunnel mean that the connector URL needs correcting. The tunnel's proxy returns the server's response as it is and logs `request completed` with the redirect status. Edit the connector URL so that it contains the final path. A trailing slash counts as part of that path: if the server's final path is `/mcp/`, the connector URL should end in `/mcp/`.